**Q: Our codebase is huge. My understanding is that if a big rule-extraction run in the Code Modernization plugin stops halfway, the finished work isn't thrown away. True?**

True, on Claude Code builds with the Workflow tool. There the Code Modernization plugin's large runs are resumable: a stopped run resumes in the same session with its run ID, and the agents that had already finished replay from the journal. Note the condition that the resume happens in the same session.

The `extract-rules` step, which pulls business rules out of the legacy code, also shards its work by module and asks before a big run. Older Claude Code builds fall back to plain subagents automatically.